Verifying a federated setup for Claude Tag is largely your own job, because Anthropic performs no review of the gateway, trust policy, or authorization server you use. For gateways alone, the console can test one thing at connection time: that a token whose subject names some other organization gets rejected. This test is the connection check in Federated agent access, and the other three connection types don't have it.